**Q: Someone left our company and their plugin is still hanging around. I believe the Claude API can delete it even though it was theirs and not the org's. True? I'd like to automate cleanup.**

True. Delete Plugin, in the Claude API's beta Organization endpoints, works on a Plugin that belongs to the organization or to a member, including a member who has since left:

```
DELETE /v1/organizations/plugins/{plugin_id}
```

The deletion is permanent and removes the Plugin with every version it holds, exactly as when an administrator deletes it in claude.ai. For automated cleanup, Anthropic's documentation gives a warning: do not delete a Plugin only because your pipeline did not create it, since a member or an administrator might have added it in claude.ai.